**I built a Claude plugin that other people might find handy. How do I get it in front of users outside my own company?**

Submit it to Anthropic's directory. A Claude plugin, meaning a package of skills, MCP connectors, and commands and agents, gets published there through a submission that Anthropic checks before listing it. Once it's published, people on Free, Pro, Max, Ultra, Team and Enterprise plans can find and add it. "Publish to the directory" in the Claude docs covers who can submit and what review involves, so read it first to confirm that you're eligible. For a narrower audience, Team and Enterprise plans also let you share a plugin with specific people or publish it to your organization.